Someone who wants to see how Claude Code's permissions, environment, hook registration, or model and tool preferences can be written in a `settings.json` file can look at examples from people on the team behind anthropics/claude-code-playground. Some are whole files and others are fragments. They come with a caveat that applies to all of the `claude-code/` setups: these are "personal setups shared as-is, not recommendations." On GitHub, the examples sit in that repository's `claude-code/settings/` directory.